Three tool names, `so_search`, `get_content` and `answers`, appear together under the heading "Tools" on one plugin page in the Claude marketplace. The plugin that supplies them is described by its listing as a way for AI tools and agents to access trusted developer knowledge. Anyone who meets this set of three identifiers in the marketplace is looking at the tools of the Stack Overflow plugin.